# Troubleshooting claude.ai Imports in Claude Desktop on 3P

These entries cover the **Import from Claude** wizard in Claude Desktop on third-party (3P), which copies claude.ai chats and projects into the app.

**Chats and projects I deleted have reappeared.**
This follows a repeat import. Importing from claude.ai again creates no duplicates, but it does bring back the chats and projects you deleted in Claude Desktop since the earlier import.

**I can't export from my Team or Enterprise workspace.**
Member data export, the claude.ai setting that lets members export their own conversations, may still be off. A workspace owner opens **Organization settings > Data and privacy** on claude.ai and turns on **Allow members to export their own data**. Only workspace owners see this toggle, so a regular member needs to ask one. A HIPAA-ready organization can't turn it on.

**I am a workspace owner, and the toggle isn't on that page.**
In that case you can't turn on member data export yourself. Contact Anthropic support.

**Sign in to claude.ai doesn't work for my organization.**
Find out whether your claude.ai organization uses customer-managed encryption keys. Members of such an organization can't import with **Sign in to claude.ai**. Some of these organizations can still export from claude.ai. If yours can, download the export and choose the file in the wizard.

**My organization uses customer-managed keys, and the file option is turned off too.**
The administrator has likely set `allowedOrganizationUuids` under `claudeAiImport` in the managed configuration. That key lists the organizations users may import from, and it turns the file option off. The downloaded-file route works only when the key isn't set.